The IT manager at a mid-sized firm in Busan keeps an inventory of every add-on the lawyers connect to Claude. A partner has asked to add a Korean law service, and the manager needs the exact names of the functions it exposes for the spreadsheet.

The service is SuperLawyer, a plugin built by Law&Company, and its Claude marketplace listing names three tools:

```
ask_superlawyer
ask_with_matter
list_matters
```

The listing describes the SuperLawyer MCP server's abilities separately from these names. The server answers questions on Korean statutes and case law with cited sources, supports analysis over documents in case knowledge bases, and lists the cases in a workspace so that the user can choose one. The manager records `ask_superlawyer`, `ask_with_matter` and `list_matters`, and notes that a SuperLawyer account is required.